A student finishing a capstone project sees a table of Zoom credentials and assumes he must fill in every row before his service will run. His mentor tells him to decide something first.

The RTMS reference in the partner-built Zoom plugin for Claude, part of the GitHub repository anthropics/knowledge-work-plugins, states: "Choose one credential mode per deployment: OAuth or Video SDK credentials." Its table marks each credential as required only in its own mode.

OAuth mode requires `ZOOM_CLIENT_ID` and `ZOOM_CLIENT_SECRET`, used for RTMS subscription and authentication in Meetings/Webinars mode; Server-to-Server OAuth mode requires `ZOOM_ACCOUNT_ID`. Video SDK RTMS mode requires `ZOOM_VIDEO_SDK_KEY` and `ZOOM_VIDEO_SDK_SECRET`, for RTMS with Video SDK sessions. The student's project works with meetings, so his Zoom RTMS deployment takes the OAuth credentials and leaves the Video SDK pair out.